**What stops a malicious plugin from hiding instructions that hijack the scan-plugins reviewer?**

According to the isolation note in the README for scan-plugins, the plugin policy scanner in anthropics/claude-plugins-community, the reviewing model (`claude-opus-4-8` by default) is given no tools. The README concludes that text in a plugin "can at most change its own verdict". In that setup the model sees only the request and can't read the runner, run anything or use the network. A swayed verdict is still possible, and the README names three limits on it: the policy prompt, a strict check of the answer's shape, and human review.